**Claude Desktop versions and content in Cowork events**

Devices on a Claude Desktop version earlier than 1.15962.0 can send content in Cowork's OpenTelemetry events whatever an admin configures, since they honor neither the organization's Content capture checkboxes nor the device-level key. From 1.26832.0 onward, both are honored. To keep content out of the Cowork sessions that run on a particular device, deploy an empty list, `[]`, to it as the value of `otlpContentCapture`, which applies once Claude Desktop restarts.